Validation and audit trails are two of the measures that Anthropic's Enterprise AI Transformation Guide for Life Sciences calls for under Good Practice (GxP) expectations and 21 CFR Part 11, the rule that applies to electronic records and signatures. Validation should be appropriate to the system's risk, with documented evidence that the system does what it is intended to do. Audit trails should be tamper-evident, attributable and readily searchable, and they should show who did what and when.